**Anatomy of Claude's oversized-image error message**

The oversized-image error message appears when an image block with `"transformations": {"oversized_image": "error"}` would be resized in a Claude Messages request. It gives the image's dimensions, the size it would be downsized to, and two remedies: scale to at most that size, or set `oversized_image` to `"downsize"`. That size preserves your aspect ratio and is the largest one accepted by every model named on the request.

```text
messages.0.content.0: image dimensions 1920x1080 exceed the maximum image size of a model named on this request and would be downsized to 1456x819; scale the image to at most 1456x819 or set the image's oversized_image setting to "downsize"
```